**I own a plugin that's synced with a Git repo. I pushed an update and I still have the previous version. Is that something Claude Platform does on purpose?**

It can be. A change dated January 7, 2027 allowed Git-synced updates to member-owned plugins to wait for their content scan. During that wait, the member keeps the plugin version they already have, which matches what you describe. The scope was specific: the update arrives through Git sync, and the plugin is owned by a member. The change also said that such updates *can* wait, so a held update is one possible explanation here rather than a certainty for every push.